`client.files`, on an `anthropic.Anthropic()` client, exposes the Claude Files API to Python programs. Because the Files API is out of beta, calls made through it take no beta header. The `anthropic` Python SDK must be version 0.124.0 or later.

```python
import anthropic
from pathlib import Path

client = anthropic.Anthropic()
uploaded = client.files.upload(file=Path("handbook.pdf"))
```

The upload stores the file so that Messages API requests can reference it by `file_id`.